An alert keeps firing in the logs of a museum's audio-guide chatbot: "answer came from the backup model, but no refusal recorded." The developer suspects that the logging drops data.

Nothing is missing. The chatbot uses server-side fallback, a Claude API beta (header `server-side-fallback-2026-07-01`) that retries a refused request on another model. A `fallback` block in a response records a refusal and gives its category. When the fallback model answers and no such block appears, sticky routing sent the turn straight to the fallback model. No model declined on that turn.

The alert should therefore not treat a `fallback` block as the only sign of a fallback answer. To identify these turns, the developer looks for the turn's `fallback_message` entry. A turn answered by the fallback model that has this entry and no `fallback` block was routed directly.